# Design Note: Describing the Meal Plan Task to the Evaluator

The prompt engineering exercise in Claude Academy's "Claude with Amazon Bedrock" course builds a prompt that turns an athlete's height, weight, physical goals and dietary restrictions into a one-day meal plan. Testing uses the improved pipeline in the notebook `001_prompting.ipynb`. Its Python `PromptEvaluator` class receives a description of the task in two places, one for creating test data and one for grading.

**Test data.** The `generate_dataset` method creates test cases from three arguments:

| Argument | What it supplies |
|---|---|
| `task_description` | An explanation of what the prompt should do |
| `prompt_inputs_spec` | The inputs the prompt requires |
| `num_cases` | How many test cases to generate |

```python
evaluator = PromptEvaluator(max_concurrent_tasks=3)

dataset = evaluator.generate_dataset(
    task_description="Write a compact, concise 1 day meal plan for a single athlete",
    prompt_inputs_spec={
        "height": "Athlete's height in cm",
        "weight": "Athlete's weight in kg",
        "goal": "Goal of the athlete",
        "restrictions": "Dietary restrictions of the athlete"
    },
    num_cases=3
)
```

The specification is a dictionary from input name to description. The descriptions are where the units appear: centimeters for height and kilograms for weight. This call asks for three cases.

**Grading.** Requirements on the output go to a different method. `run_evaluation` accepts an `extra_criteria` argument, a block of text that guides the grading. For this task the text says that the output should include a daily caloric total, a macronutrient breakdown, and meals with exact foods, portions and timing.

The division is therefore by direction. What goes into the prompt is specified when the dataset is generated, and additional expectations for what comes out are stated when the evaluation runs.